`NOTHING FOUND` is a status a platform read can return in the alts-brief skill of Anthropic's Claude for Financial Advisors plugin. It means the platform was reached, was searched, and holds nothing for the household. Claude is told to write it as an empty result together with the search the read reports. It must not appear as a "— pending" row, since that says data is still to come, nor as a question about candidates, since that says someone else was found.